**Filling in the model name**

Omar administers the Google Cloud project for a logistics startup that runs Claude on Vertex AI. A developer tells him that the new warehouse-manual search needs a second model to turn passages into numbers, and asks which name to put in the code.

The second model is an embedding model, which converts text into a list of numbers representing its meaning. It is needed because Claude can't generate embeddings directly. The Claude Academy course on Claude with Google Cloud's Vertex AI uses `text-embedding-005` for this purpose. The name goes in the `model` argument of a call in Python with the Google GenAI SDK:

```python
from google import genai

client = genai.Client(
    project="YOUR_PROJECT_ID",
    location="global",
    vertexai=True
)

response = client.models.embed_content(
    model="text-embedding-005",
    contents="Where are the spare pallets kept?"
)
```

The resulting embeddings form the foundation for semantic search over the manual's chunks.